The Token Counting API, Models API, Org Management API, Compliance API and Computer Use are covered as Eligible Services under Anthropic's Business Associate Agreement (BAA) when used on a HIPAA-ready API organization. This coverage applies under versions of the BAA accepted after 4/1/26. Not every feature of the Anthropic API is covered, and a BAA applies only to the single organization that accepted it.